A shopper who wants to look through products, compare them, put items in a cart and then pay can do all four steps with one Claude marketplace listing from Razorpay. Checkout goes through checkout pages that Razorpay hosts, which Razorpay describes as secure; that description is the company's own. The listing that covers this path from browsing to checkout is Shop by Razorpay.